Zero data retention (ZDR) is an alternative that some organizations qualify for on Claude Opus 5.6 and Claude Fable 5.2, two models that otherwise require 30-day data retention. Claude Sonnet 5.6, Claude Haiku 5.5, Claude Opus 5.5, Claude Sonnet 5.5 and Claude Haiku 4.5 don't carry the 30-day requirement. Anyone with a ZDR arrangement, and anyone using a cloud platform, should check the model-specific data retention requirements first, because the Claude API answers a configuration that doesn't meet them with a 400 error.